Several lines come back when a developer at a catering company filters the proxy log after a test call to the menu-costing MCP server. Other connectors use the same tunnel, and she isn't sure which line is hers or what counts as success.

In a Claude Enterprise MCP tunnel, the `mcp-proxy` log's `request completed` lines have two fields that settle it. `request_host` holds the connector's hostname, so it picks out her line. `status` holds the MCP server's response:

- `200` or `202` at the time of the request means the tunnel works.
- `401` before sign-in is normal.
- No line, or another status for the call, means she must find where the request failed.

That search begins with the last 15 minutes of the `tunnel-client` and `mcp-proxy` logs. A research preview tunnel needs release 3.0.0 or later for these checks.